**Q: Is there a way to look at the docs from my checkout of anthropic-sdk-ruby?**

A rake task exists for that. The CONTRIBUTING.md file in anthropics/anthropic-sdk-ruby, the GitHub repository of the Anthropic SDK for Ruby, says to preview the documentation by running the `docs:preview` task through `bundle exec`. The guide writes the command with a `PORT=8808` setting in square brackets at the end:

```bash
$ bundle exec rake docs:preview [PORT=8808]
```

If you forget the task name, running `bundle exec rake` by itself shows all runnable commands in the repository.